`client.Files` in the Anthropic Go SDK offers more than `Upload`. The service, which gives Go programs access to the Claude Files API, has four other methods: `List`, `Delete`, `Download` and `GetMetadata`. All of them sit on the same `client.Files` service, which needs SDK 1.65.0 or later and is used without a beta header now that the Files API is out of beta.